A test script that creates a throwaway Managed Agents session may want to remove it at the end of the run. The ID returned at creation is all that the removal needs. In PHP, with the Claude SDK's beta namespace, the script passes that ID to `$client->beta->sessions->delete()`.

```php
$session = $client->beta->sessions->create(
    agent: $agent->id,
    environmentID: $environment->id,
    asyncTools: ['type' => 'enabled'],
);

// ... run the test ...

$client->beta->sessions->delete($session->id);
```